A Server Card (SEP-2127) is a JSON document at `<mcp-url>/server-card` that describes a remote MCP server's URL, headers and protocol versions. The MCP Inspector CLI uses cards in two ways: `--server-card` connects to the server a card describes, and `--method server-card/check` examines how a card is hosted.

```bash
mcp-inspector --cli --server-card https://example.com/mcp/server-card --method tools/list
mcp-inspector --cli --method server-card/check https://example.com/mcp/server-card
```